Rafael runs Claude Code from a nightly script using `claude -p` together with `--plugin-dir`, so that his team's mod is loaded. The script saves standard output to a file and discards everything else. Lately the mod has no effect, and the saved file offers no explanation.

He is throwing the explanation away. In a `claude -p` run with `--plugin-dir`, Claude Code writes the line that reports a mod problem to stderr, in the default text output format. That line names the mod and covers cases such as a code error that stops it from loading or a skipped hook. Rafael should change the script to keep stderr and read it.

One case is different: when another mod refuses his mod, the line goes to the debug log rather than stderr. If stderr shows nothing about the mod, the debug log is the next place to check.